**Q: I'm writing my own parser for Claude API responses, streamed ones included. Is there one reference that lists every shape I might see?**

Start with the Create a Message reference at `https://platform.claude.com/docs/en/api/messages/create.md`. It documents the fields of a Claude API response and the stop reasons, which are the values that tell you why a response ended. It also lists the streaming event types, so it serves the streamed half of your parser as well. The `usage` object is described there too, including cache and thinking token counts, in case your parser records those. Build your types and your branches for stop reasons and events from that reference instead of from a handful of sample responses.